Having a credential for Notion's HTTP API is one part of a Claude Tag setup, and knowing how to call that API is the other. To cover the second part, pair the Notion connector with the Notion plugin from Anthropic's plugin marketplace. The plugin can be included from the connect form when the form offers it, or added on the Skills and plugins tab.